**Q: Finance analyst, short on time. What does Anthropic show Claude doing for people in my role?**

Anthropic's Claude product overview gives three finance illustrations, all using sample data and labeled "Opus High." In the first, Claude pulls an earnings transcript and filing, extracts guidance and KPIs, and delivers a PowerPoint slide backed by a comps table (a comparison against peer companies) in Excel. In the second, it reconciles regional exports, each in its own format, into one consolidated summary in Claude for Excel, with variances flagged for review. In the third, it rolls an H2 (second-half) budget forward with a new headcount plan in Claude for Excel and flags every changed cell with notes. Finding two headcount plans in the folder, Claude first asks which is the plan of record.